**The recorded split in `_state.json`**

The recorded split is the list of case IDs assigned to each slice when hill-climbing a Claude-powered app, stored in `_state.json`. Each ID is copied exactly as it appears in the `prompt_id` field of `baseline/results.jsonl`. A runner that sanitizes ids for file paths keys its rows on the sanitized form, so in that case the sanitized form is what gets recorded. The split is fixed once and is not changed afterwards.